**Q: Android build of my Flutter Zoom Video SDK app fails in Java compile with `ZoomVideoSDKDelegate not found`. Fix?**

Add the Zoom Android artifacts to the dependencies of your app module. This fix comes from the Flutter setup guide in the Video SDK skill of the Zoom plugin, a partner-built Claude plugin in Anthropic's knowledge-work-plugins GitHub repository. The guide lists five artifacts from the `us.zoom.videosdk` group (core, video effects, annotation, whiteboard and broadcast streaming), each at version 2.3.10:

```kotlin
dependencies {
  implementation("us.zoom.videosdk:zoomvideosdk-core:2.3.10")
  implementation("us.zoom.videosdk:zoomvideosdk-videoeffects:2.3.10")
  implementation("us.zoom.videosdk:zoomvideosdk-annotation:2.3.10")
  implementation("us.zoom.videosdk:zoomvideosdk-whiteboard:2.3.10")
  implementation("us.zoom.videosdk:zoomvideosdk-broadcast-streaming:2.3.10")
}
```

The guide gives this step for the case where Java compilation fails with that specific error.